The workflows `/claude-api hillclimb`, `/claude-api cost-optimize`, `/claude-api latency-optimize` and `/claude-api migrate` can each send a user into `/claude-api build-eval`, the claude-api skill's workflow for building an eval of a Claude app. When one of them does, the build workflow recommends no onward workflow at the end. It completes its commit step, called "Make it durable", and only then does work resume in the workflow that led there.